An accountant is preparing a year-end review for a client who owns a manufacturing business. The client keeps asking whether her costs and margins are normal for the field, and the accountant needs outside figures to compare against. He wants to know what kinds of numbers he could reach through Claude.

The IBISWorld plugin for Claude, an add-on found in the Claude marketplace on claude.com, gives access to several types of industry material: revenue and employment statistics, financial ratios, risk scores, cost structures, trade data, analyst-written insights and other industry statistics. For this client's question, cost structures and financial ratios are the closest match, while the analyst-written insights supply written commentary alongside the numbers. He adds the plugin through the "Add to Claude" link on the IBISWorld marketplace page.